**Q: The task runs in the cloud, so I figured I could kick off a file cleanup and then quit Claude Desktop. And doesn't Claude get my whole drive once I say yes?**

Neither assumption holds. Claude reaches only the folders you have connected, and only with the permissions you set for them. Running in the cloud also doesn't free the task from the app. A cloud task reads and writes the files on your computer through the Claude Desktop app, which means two things: start the task from the desktop app, and keep that app open while it works.